The Version Drift checklist in the partner-built Zoom plugin for Claude covers upgrades of the Flutter Zoom Video SDK wrapper, and two of its five steps concern names, signatures and mappings. Step 2 says to "Re-validate API enum names and helper method signatures." Step 4 says to "Re-check event constants and error handling mappings." A re-test of the lifecycle sits between them as step 3.